**Q: I just installed the Claude add-in in Outlook and the setup screen says "Couldn't connect to Microsoft Graph". Did the install break?**

Not necessarily. Claude for Outlook reads mail and calendar data through Microsoft Graph, and this message has two possible meanings: access to your mailbox has not been approved yet, or the sign-in failed for some other reason.

Start by selecting Retry. If a Microsoft window opens, complete the sign-in there. Should that window say "Need admin approval", your Microsoft 365 administrator has to approve access for your organization.

The setup screen may also change to "Your admin needs to approve access" or "Your admin needs to grant you access". Both of those need your administrator to act as well.